**Git worktrees in Claude Code**

A git worktree is a separate working directory that has its own files and its own branch, while sharing repository history and the remote with your main checkout. Claude Code can run each session in a worktree of its own. Every session then edits a separate copy of the project's files, so parallel sessions don't collide. One session can build a feature while a second session fixes a bug in the same repository.